Postman and status.zoom.us appear in the last two steps of the troubleshooting checklist in the partner-built Zoom plugin (anthropics/knowledge-work-plugins). Step six recommends testing a failing Zoom REST API call with Postman in order to isolate whether the problem lies in the code or in the API. Step seven recommends visiting status.zoom.us, the Zoom Status page, to check Zoom's status.